An engineer has three candidates for the certificate authority (CA) of a Claude Enterprise MCP tunnel: an intermediate CA, a publicly trusted root, and a new self-signed root created privately for this tunnel alone. Only the third one fits. The intermediate and the public root are both the wrong kind of CA under the Type requirement, which asks for a private, self-signed root. The third candidate also meets the Use requirement, because it serves the tunnel and nothing else.